**Shared-directory marketplaces in Claude Code: editing in place**

A marketplace added from a shared directory lets its operator edit plugins in place. For plugins whose `source` is a relative path, Claude Code reads the files directly from that directory and does not copy them. Users pick up the edits the next time they start a session or run `/reload-plugins`. Neither an update step nor a version bump is involved.